`invalid_tool_input` is an error that can occur in programmatic tool calling, the Claude API feature in which Claude calls your tools from code in a code execution container (tool version `code_execution_20260120` or later). It means invalid parameters were passed to the code execution tool. The value appears inside the response, as the `error_code` on the `code_execution_tool_result` error block.